A robotics club built its own sandbox image so that the agent would have a cross-compiler for the club's firmware. Now the agent reports that the firmware repository isn't there.

With self-hosted Claude Managed Agents, the first place to look is the session's events. A failed clone produces a `session.error` event that names the cause, and fixing that cause is the remedy.

The club's session has no such event, which shifts attention to the image. A custom sandbox image has to run the `cma-with-repositories` script before the worker, the process that runs tools such as `bash`. That script is what clones the session's repositories. The club's image starts the worker directly, so the fix is to make it run `cma-with-repositories` first.